**I've used the Claude API for a while and was about to reuse my usual headers for the Claude Tag bundle plugins endpoint. Which version, beta value and auth style does Anthropic's example use?**

Anthropic's example for Get Bundle Plugins, the beta endpoint `GET /v1/organizations/claude_tag/bundles/{bundle_id}/plugins` that returns the IDs of a Bundle's Plugins, sends these three headers:

```
anthropic-version: 2026-10-21
anthropic-beta: experimental-claude-tag-2026-10-21
Authorization: Bearer $ANTHROPIC_API_KEY
```

The beta value is `experimental-claude-tag-2026-10-21`, and it is paired with version `2026-10-21`. The API key travels as a Bearer token in the `Authorization` header. Compare your existing headers against these exact strings. The endpoint's definition marks `anthropic-version` and `anthropic-beta` as optional, though the example includes both.